# Predict the result: a PHP sync job updating a Managed Agents agent

A scheduled PHP job applies checked-in agent definitions to Claude Managed Agents (beta). Decide what each run does before reading the answer. The answers describe the Claude API, and some behavior differs on Amazon Bedrock.

**Run 1.** The job sends only a new `description`.
*Answer:* The description changes and a new agent version is generated. Fields left out of the request keep their values.

**Run 2.** The update includes `requestOptions: ['extraBodyParams' => ['tools' => null]]`.
*Answer:* The agent ends up with no tools. The PHP SDK clears fields through extra body parameters. For the system prompt and description, the form is `requestOptions: ['extraBodyParams' => ['system' => null, 'description' => null]]`.

**Run 3.** The agent stores three skills, and the job sends a `skills` array holding one.
*Answer:* One skill remains. `skills`, `tools` and `mcp_servers` are replaced in full by the array sent, and an empty array or null empties them.

**Run 4.** The job resends a custom tool without `permissionPolicy`, the PHP name for `permission_policy`.
*Answer:* That tool's policy falls back to `always_allow`. Session updates carry the same risk, so check tools that were read and sent back.

**Run 5.** The job omits `version` while a colleague concurrently edits the same `metadata` key, also without `version`.
*Answer:* The later write wins and neither side gets an error. Omitting `version` applies an update unconditionally, which fits a loop that owns the agent.

**Run 6.** The target agent is archived.
*Answer:* The API rejects the update.

**Run 7.** Many writes hit the agent at once.
*Answer:* A request can fail with a 429 error.